**Two CAs now show up on our tunnel's page in claude.ai. Which one goes, who removes it, and when? Claude Enterprise MCP tunnel, mid-replacement.**

The one to revoke is the certificate authority (CA) matching the old fingerprint you recorded earlier in the procedure. An Owner does the revoking, under **Certificates**, and only after your test of the tunnel with a tool call has passed.

That rule is identical whether you supplied a CA together with its key ("Replace your own CA") or supplied a server certificate ("Replace the CA of your server certificate"). Give the Owner the recorded fingerprint so that they pick the right entry. Revocation is immediate: any install still using the revoked CA fails requests until an Owner adds it back or you replace it.